**Q: A friend mentioned that Claude gives you some kind of monthly report about yourself. Is it a score that tells me I'm using it too much?**

It isn't meant as a verdict on your usage. The feature is Claude's monthly recap, and it shows you how you have been using Claude: the topics you spent time on, when you tend to reach for it, and where you might try something new. It is designed to reflect those patterns back to you without judgment, so that you decide what to change, if you want to change anything at all. The recap is offered on Free, Pro, Max, and Ultra plans, it only appears when memory is turned on, and it isn't available on Team or Enterprise plans.